A food-delivery company sends all PostgreSQL traffic through a connection pooler in transaction mode, and an engineer plans to give a self-hosted Claude Managed Agents server only the pooler's address.

That address can't serve every connection. With `store.backend: postgres`, three further connection strings each default to the main one, `store.database_url`:

- `store.control_database_url` is for the server's own upkeep connections, such as its heartbeat.
- `store.listen_database_url` is for the single connection on which the server listens for notifications.
- `store.migrate_database_url` is what the server's `migrate` command uses.

A pooler in transaction mode can't carry the listen connection or the migrate connection. If the main string points at such a pooler, the engineer gives those two a connection string that avoids it, using `CMA_STORE__LISTEN_DATABASE_URL` and `CMA_STORE__MIGRATE_DATABASE_URL`.